An agent that runs slow tools needs clear points at which to quit. Nothing left in progress when Claude finishes its turn is the simplest. A half-hour wait after a finished turn, with no job completing, is the second. The third is a response that halted for some other cause, `max_tokens` being one, and such a response isn't stored in the conversation history. Those are the response-based exits of Anthropic's example Python loop for async tools on the Claude Messages API, the feature where slow calls are answered as `running` and completed later.